**Who allowed a Cowork action, and what a request cost**

For any tool action in Claude Cowork, an organization can tell whether the user approved it, the user rejected it, or it started automatically because existing permissions allowed it. For any API request, it can see which model was used, the token counts, an estimated cost, how long the request took, and errors that came back. On Team and Enterprise plans, both sets of data come from the approval decision and API request events in Cowork's OpenTelemetry export.